**How do I use a beta feature of the Claude API over plain HTTP? I want refusal fallbacks on Claude Fable 5.2.**

Send the `anthropic-beta` header, which carries beta feature IDs and is required whenever a request uses a beta feature. Refusal fallbacks re-run a request on another model, inside the same call, when safety classifiers decline it on `claude-fable-5-2`. Pair the `fallbacks` parameter with the ID `server-side-fallback-2026-07-01`:

```bash
curl -s https://api.anthropic.com/v1/messages \
  -H "Content-Type: application/json" \
  -H "x-api-key: $ANTHROPIC_API_KEY" \
  -H "anthropic-version: 2026-10-21" \
  -H "anthropic-beta: server-side-fallback-2026-07-01" \
  -d '{
    "model": "claude-fable-5-2",
    "max_tokens": 16000,
    "fallbacks": [{"model": "claude-opus-4-8"}],
    "messages": [{"role": "user", "content": "Hello"}]
  }'
```

This array form also accepts `server-side-fallback-2026-06-01`. The Batches API rejects `fallbacks`. The parameter is unavailable on Amazon Bedrock, Vertex AI and Microsoft Foundry, and it isn't listed for Claude Platform on AWS.